An overall testing budget is one approved amount of money that covers a series of billed timing runs against the Claude API. It applies when latency testing needs more than one run, and it replaces a separate yes for each of them. The budget authorizes every run that fits inside it and nothing beyond it, so spending past the approved amount is not covered.